**How do I set a Claude Office add-in value, like a region, for just one person?**

Send a Microsoft Graph PATCH to that user. On Anthropic's Entra app, the command is:

```bash
az rest --method PATCH \
  --uri "https://graph.microsoft.com/v1.0/users/<upn>" \
  --body '{"extension_c2995f3111e74882b7a7ef9def0a0266_<key>":"<value>"}'
```

Replace `<upn>` with the user principal name and `<key>` with the attribute name, such as `gcp_region`. This is the normal path for non-secret keys like regions and project IDs. Secrets need more thought: a `gateway_token` or `google_client_secret` value written this way lands in shell history and in the transcript of the conversation where you run `/claude-for-msft-365-install:update-user-attrs`. If that is a problem, use the command's bulk CSV path, where values never enter the chat.